**Claude Code 2.0.10**

Version 2.0.10 of Claude Code, Anthropic's agentic coding tool for the terminal, rewrote the terminal renderer for what its notes call a "buttery smooth UI." From this release, PreToolUse hooks could modify tool inputs. MCP servers could be enabled or disabled either by @mentioning them or from `/mcp`. Bash mode gained tab completion for shell commands, and pressing Ctrl-G opened the prompt for editing in the text editor configured on the user's system.